`modelPricing` is a Claude Code managed setting that makes the cost figures shown to developers use an organization's contracted rates instead of list price. Without it, Claude Code computes every figure at list price, so the numbers in `/usage`, the status line, and OpenTelemetry don't match the bill of an organization that pays contracted rates. The setting requires Claude Code v2.1.242 or later. It affects reporting only: what Anthropic charges stays the same whether or not `modelPricing` is set.